**Q: A failure ratio went from nothing to alert level at the exact moment we deployed, and it has been flat ever since. I suspect the new build may just be counting something we never measured before. Is that plausible?**

It is, and the `incident-investigate` checklist in Anthropic's claude-tag-oncall plugin describes this exact shape under "New metric vs new behaviour". A ratio that steps from nothing to the alert level exactly at a deploy and then holds flat may be new instrumentation, counting failures that the old build produced silently. In that case the measurement is new and the failures aren't. Check whether the metric had any data before the rollout, and do that before calling the step a regression.